"Our Drive connection to Claude seems to be gone," a marketing lead tells Tomás, the administrator at a small publisher. Tomás suspects that a colleague switched it off, and he would like the folder it used before he sets anything up again.

The Claude Compliance API keeps a feed of organization activities, and disabling a Google Drive integration is recorded there as `claude_gdrive_integration_deleted`. He requests only that type:

```
GET /v1/compliance/activities?activity_types[]=claude_gdrive_integration_deleted
```

The entry names the disabled integration in `integration_id`, and `actor` shows who performed the action. Its `folder_id` identifies the Google Drive folder that the integration was connected to, when that folder is known; otherwise the field is missing or null. A page can hold fewer than `limit` activities while `has_more` is `true`, so Tomás keeps paging until `has_more` is `false`.